**Unconfigured fallbacks and the Claude API response**

Fallbacks on the Claude API let a blocked request move to another model, but they take effect only after the customer opts in and configures them. Until then, a request blocked by the safeguards of Claude Opus 5.6, Opus 5.5, or Opus 5 does not switch models. The API returns a 200 response with a stop reason. Because the status code is 200, the stop reason is the part of the response that reflects the block.